Two bugs land on a chess coaching app's tracker the morning after a server upgrade. Uploading a finished game, with 80 annotated moves sent to the agent at once, fails. Disconnecting the opening-database integration from a live lesson fails too, and the agent keeps using it.

Both are `400` errors that self-hosted Claude Managed Agents 0.20.0 introduced for requests that worked in 0.18.0.

For the upload, one request can send at most 50 events. Split larger batches, for example into one request of 50 events and one of 30.

For the disconnect, removing an MCP server from a session takes two changes: the MCP server and its toolset must both be removed in the same update. An update that drops only the server is rejected, and the agent keeps its access, so the app must not treat the failed call as a disconnect.